The `retention_sweep` event in Claude Code reports why the retention sweep was paused. The sweep is the cleanup that deletes files under `~/.claude/` older than `cleanupPeriodDays`, and Claude Code pauses it whenever it can't safely determine the retention period. Two causes also produce a warning in `/status`: a settings file that can't be read or parsed, and settings errors while `cleanupPeriodDays` or `desktopSessionCleanupPeriodDays` is set. That warning remains until you fix the cause.